**We want every Claude Tag credential managed in code, including one that uses `oauth2_authorization_code`. Feasible?**

For that credential, code can only read it. The Claude Tag API (beta, Claude Enterprise organizations only) adds four credential types: `bearer`, `basic`, `gcp_service_account_key` and `oauth2_jwt_bearer`. A Bundle credential with any other `auth.type` is read-only to the API, and `oauth2_authorization_code` and `aws_sigv4` are two examples.

Your code can list them with `GET /credentials` or fetch one with `GET /credentials/{credential_id}`, and they come back with `read_only` set to `true`. An update or delete returns `400` with `credential_read_only`. Plan for a person to change or remove these credentials in claude.ai, and keep your automated writes to the four supported types.